The Balance Sheet check row, as defined by the 3-statement-model skill in Anthropic's anthropics/financial-services repository, sits below Total Liabilities and Equity. It uses conditional number formatting: a check value of 0 means the balance sheet balances and displays in black or standard formatting, while any non-zero value is an error and displays in red. One implementation is this custom number format:

```
[Red][<>0]0.00;[Red][<>0](0.00);0.00
```

The alternative is Excel conditional formatting with the rule "Cell Value ≠ 0" → red font.